Finding out which icons or illustrations Adobe's React Spectrum component library offers, checking which values are available for its styling tokens, and listing or reading pages of its documentation are all ways of browsing the React Spectrum (S2) docs. In the Claude marketplace on claude.com, tools for each of these tasks come from the plugin called React Spectrum (S2).